Estimating a treatment effect under ideal adherence calls for analyzing only the participants who followed the study as planned. Three conditions identify them: a minimum share of planned doses received, for example ≥80%; every required efficacy assessment completed; and no major protocol deviation that affects efficacy. The resulting analysis plays a supportive role for efficacy. The clinical-trial-protocol skill, which Anthropic publishes in anthropics/life-sciences, names this group the Per-Protocol (PP) population.